At 150K input tokens, by default, a conversation sent to the Claude API with the right beta option gets its older context summarized automatically. The summarizing happens server-side, and the caller's job is to send the resulting block back on each following request. Picture a coding session in which a user builds a web scraper over many turns: the history grows until it reaches the threshold, and the earlier turns are then condensed. The beta feature behind this is called compaction, and it works with Fable / Mythos 5/5.1/5.2, Opus 4.6+ and Sonnet 4.6+.